Five tries per brief is the routine for a startup's Claude product-name brainstormer, and its developer numbers them 1 to 5 in a custom log. Moving to Claude Platform's hillclimb eval report means recording each try as a `RepResult`, the v2 state schema's record of one rep (a repeated run of a case under one variant).

`scores` maps metric ids to numbers, in the shape `{ [metric_id]: number }`. `rep` is optional and 0-based, so the first try is 0, and it defaults to the array index when omitted.

```json
"results": {
  "v1": [
    { "rep": 0, "scores": { "catchy": 7, "on_brief": 1 } },
    { "rep": 1, "scores": { "catchy": 5, "on_brief": 0 } }
  ]
}
```

Here both `rep` values equal their array positions and could be dropped. The keys in `scores` are the `id` values from the top-level `metrics` list.